Discarding a whole response, tool calls included, is the right handling in one rare Claude Messages API case: the output doesn't match the schema the application supplied. Code that executes every tool call it finds in a response would act wrongly here, because those calls must not be run. An application guards against this by checking the response's `stop_reason` field first and dropping the response when the value is `"schema_enforcement_failed"`.